Priya builds quarterly forecasts in Excel and asks Claude long, detailed questions about her models. Typing them out slows her down, and she would rather just say what she wants. Claude for M365 has a feature for this called dictation, which turns speech into prompt text. It works in Claude for Excel, PowerPoint, Word, and Outlook, so Priya could use it for her slides and email as well. She clicks the microphone icon in the chat input, speaks, and watches her words fill the composer, the box where a prompt is written. Two conditions apply. She must be working in the desktop version of the application, not Office on the web. Her organization must also use direct Claude authentication rather than connecting Claude for M365 through a third-party platform.